A marathon organizer's script has an agent reconcile timing-mat data for thousands of runners. One night the script quit on a failed turn, yet the session later contained a finished answer that nobody had asked for a second time.

Claude Managed Agents (beta) can recover this way. The session went idle with `retries_exhausted`, the stop reason for an agent turn that failed on an error. The agent had started a workflow run, which executes a program that runs many agents in the background. When a run has ended and the agent hasn't read its result, the server starts a new turn with no input from the client, and the session returns to `running`.

A loop that breaks on `retries_exhausted` exits even when that turn is about to begin. To catch the answer, keep reading and wait for the next `session.status_idle`.